**`reason` in `CancelledNotificationParams`**

`reason` is an optional string in `CancelledNotificationParams`, the params type of the Model Context Protocol (MCP) `notifications/cancelled` notification in specification version 2026-07-28. It describes why the request was cancelled. The text MAY be logged or presented to the user. A cancellation is valid without it, since `requestId` is the only required field. These params include a reason:

```json
{ "requestId": "123", "reason": "User requested cancellation" }
```